**Q: Can I send Claude Opus 5.6 screenshots along with a giant codebase and have it return a diagram image?**

A: You can send both, but you won't get an image back. Claude Opus 5.6 accepts text and images as input and produces text only.

Size is generous on the input side: the context window is 1M tokens. The response is capped separately at 128K tokens, which is the maximum output on the synchronous Messages API, so a million-token window doesn't mean a million-token answer.

If the codebase relies on very recent libraries, keep the model's dates in mind. For Claude Opus 5.6, the training data cutoff and the reliable knowledge cutoff (the date through which its knowledge is most extensive and reliable) are both October 2026.